**Q: Does Anthropic's knowledge-work-plugins repo have anything on feeding my own video into a Zoom session on Windows, sort of like a fake webcam?**

Yes. The Zoom plugin in the `anthropics/knowledge-work-plugins` GitHub repository, under `partner-built/zoom-plugin`, includes a Windows Video SDK example titled "Send Raw Video". It contains C++ code for sending custom video into a Zoom Video SDK session as a virtual camera, meaning your program supplies the frames that participants see. The file is at `partner-built/zoom-plugin/skills/video-sdk/windows/examples/send-raw-video.md`. It also names Zoom's official sample for the same task, `VSDK_sendRawVideo`, which lives in Zoom's `videosdk-windows-rawdata-sample` repository at https://github.com/zoom/videosdk-windows-rawdata-sample.